"Remote Control is only available when using Claude via api.anthropic.com" means a Claude Code session isn't talking to the Anthropic API directly. Remote Control, which connects claude.ai/code or the Claude mobile app to a session on your machine, requires that direct connection. The error occurs on Amazon Bedrock, Google Cloud's Agent Platform, and Microsoft Foundry. It also occurs when `ANTHROPIC_BASE_URL` points at a host other than `api.anthropic.com`, such as an LLM gateway or proxy, even if you sign in with claude.ai.